**Should my MCP server put `offline_access` in the `WWW-Authenticate` scope so that clients get refresh tokens?**

Leave it out. Under Model Context Protocol proposal SEP-2207, created on 2026-02-04, an MCP server acting as an OAuth 2.0 Protected Resource SHOULD NOT include `offline_access` in the `scope` parameter of its `WWW-Authenticate` headers. Refresh tokens are not something the resource requires, and listing the scope there would imply that they are. The request belongs to the client: one that wants a refresh token and can store it securely may add `offline_access` itself when the Authorization Server metadata lists it in `scopes_supported`. For authoritative requirements, read the current MCP specification, as SEP-2207 is a historical record.